`rate_limits` appears at two levels of the Claude Admin API's Python SDK. Directly under `client.beta.organization`, its `list` method accepts `model` and `group_type` and calls `GET /v1/organizations/rate_limits` for the whole organization. Under `workspaces`, `list` takes a workspace ID and returns that workspace's limits. Both lists support pagination, so a single response should not be assumed complete.

```python
client.beta.organization.rate_limits.list(model=..., group_type=...)
client.beta.organization.workspaces.rate_limits.list(workspace_id)
```